**Fetching usage items and cost items for an organization in Python**

Cost items (`BetaAnalyticsCostItem`) come from GET /v1/organizations/analytics/cost, and usage items (`BetaAnalyticsUsageItem`) come from GET /v1/organizations/analytics/usage. For both, the Anthropic Python SDK uses `SyncReportPageCursor` as the page type rather than `SyncPageCursor`. A program that needs these items calls one of two beta methods: `client.beta.organization.analytics.cost.list(**params)` for cost and `client.beta.organization.analytics.usage.list(**params)` for usage.

```python
client.beta.organization.analytics.cost.list(**params)
# SyncReportPageCursor[BetaAnalyticsCostItem]
client.beta.organization.analytics.usage.list(**params)
# SyncReportPageCursor[BetaAnalyticsUsageItem]
```